An engineering manager, Samuel, approves a plain repository secret for one small internal tool's release job. He reasons that a leak could hurt only that tool and that only organization Owners can publish anyway. Both assumptions are wrong for the MCP Registry, which is in preview.

After a workflow authenticates to an organization namespace, the resulting registry token can publish, and overwrite, any server under `io.github.<org>/*`. The server in the current repository is just one of them, so the token is a high-value credential. The useful question is who can cause code to run in a job where the secret is exposed. By default the answer is every repository writer, through branch or tag pushes. A plain repository secret therefore extends publish access to everyone with write access. Samuel should move the token to a GitHub Environment secret and restrict that environment.